**Streaming looks frozen while Claude Opus 5.6 thinks**

*Our chat UI used to show reasoning summaries trickling in. On Opus 5.6 it sits blank, and sometimes our client times out. Is streaming broken?*

Streaming works, but the timing of summaries changed. With `display: "summarized"`, Claude Opus 5.5 streams each thinking summary during the reasoning. Claude Opus 5.6 returns each summary after the reasoning ends, and the rest of the response still streams.

The connection isn't silent during that wait. While Claude Opus 5.6 thinks, the API sends an empty `thinking_delta` event about once a second. If your client has an idle timeout, reset it on any event, including those empty ones. Also update the interface to show progress until the summary arrives.